**What `PROXY_IMAGE` and `TUNNEL_CLIENT_IMAGE` point to**

`PROXY_IMAGE` names the `tunnel-gateway` image and `TUNNEL_CLIENT_IMAGE` names the `tunnel-client` image in the `.env` file of a Claude Enterprise MCP tunnel on Docker Compose. By default both come from Anthropic's public registry, pinned by digest:

```bash
PROXY_IMAGE=us-docker.pkg.dev/anthropic-public-registry/images/tunnel-gateway@<gateway-digest>
TUNNEL_CLIENT_IMAGE=us-docker.pkg.dev/anthropic-public-registry/images/tunnel-client@<client-digest>
```

If you copied the release to a private registry, substitute your copies' addresses. For any image that you built for a forward proxy, write `<repository>@<digest>` and sign in to your registry on each host.